**Q: So I got a text message that says it's from Claude Duet, with a link asking me to enter my password so it can finish a task. It looks pretty convincing. Should I do it?**

Don't enter it. Claude Duet's sign-in form, the form where you type a website password for Anthropic's agent, appears only inside the Claude app and only during a sign-in you asked for. It never arrives as a link, a text message, an email, or a website other than claude.ai. Anthropic's warning is direct: if something that looks like Claude Duet asks for your password anywhere else, it's not legitimate. A texted link fails that test.